**A Python snippet that tells operators whom to ask about a Claude Tag error**

Some failures in the Claude Tag API (beta, limited to Claude Enterprise organizations) are resolved outside the calling code. This function takes a parsed error body and returns a hint for three `400` responses that can follow an attempt to add repositories to a Bundle.

```python
def hint(body: dict) -> str:
    details = body["error"].get("details", {})
    code = details.get("error_code")
    if code == "bundle_on_call":
        return "Edit this Bundle in claude.ai."
    if code == "cmek_not_ruled_out":
        return "Ask the Anthropic account team what can be changed."
    if code == "repository_not_available":
        return f"Check the GitHub connection for {details.get('repositories')}."
    return "Handle by HTTP status."
```

The first branch handles the message `bundle_id: the on-call bundle is edited in claude.ai`. That Bundle belongs to the organization's on-call setup, and the API turns away even a request that would leave it unchanged.

The second branch avoids saying that customer-managed encryption keys (CMEK) are in use, because `cmek_not_ruled_out` doesn't establish that. The organization may use CMEK, may only be approved for it, or may have a setup where Anthropic can't exclude it. In each case the API blocks what it blocks for `cmek_operation_unsupported`: adding repositories or plugins, and adding or updating credentials or domain entries. A production version would give both codes the same hint.

The third branch prints `error.details.repositories`, which lists each added entry that names nothing Claude's GitHub App reaches in a GitHub organization connected in claude.ai. The operator checks those entries in two places: the connection in claude.ai and the App's installation.